**`conflicting_path` in a `memory_path_conflict_error`**

`conflicting_path` is an optional string in the `memory_path_conflict_error` of the beta Memories API for Claude Managed Agents memory stores. It holds the path that blocked the write: either the requested path, or the path of a memory that is an ancestor or descendant of it. Code handling the error should use `conflicting_path` and `conflicting_memory_id` instead of `message`.

```
type: "memory_path_conflict_error"
conflicting_memory_id: optional string
conflicting_path: optional string
message: optional string
```